A writer preparing a talk on agent harnesses needs the before-and-after numbers for a case where changing how tests were verified changed which tests got written. The archived Anthropic repository riv2025-long-horizon-coding-agent-demo supplies them in its CLAUDE.md. In issue #17, all 220 tests were frontend-only, because passing a test required a Playwright screenshot. The project then added backend-verify.cjs, a script whose result file could stand in for a screenshot.

After that backend verification fix, the issue #22 agent run had 54 of 54 tests passing, according to the file: 3 shared, 7 infrastructure, 6 backend and 38 frontend. Split by verification tool, 18 tests used backend-verify.cjs and 36 used Playwright variants. The file also reports that the build order was correct, running shared, infra, backend and then frontend, and it labels the fix a success.